**The previous session rule and Cowork cloud sessions**

The previous session rule in the Claude Enterprise Analytics API depended on a Cowork cloud session, which is a sandbox where Claude runs code. A chat in Chat and Cowork unified counted as a session after moving into one, including on later days. Uploading some types of files could cause the move. A chat kept following this rule until the November 20, 2026 change reached it, and its activity from before then was not recounted.